**No summary from a Slack, Teams, or scheduled request**

Claude Code has no way to confirm that a relayed or automated message came from the person whose account runs the session. That applies to messages passed in from Slack, Teams, or a project thread, including ones you typed yourself, and to prompts from a cloud scheduled task or another program. A summary request arriving by any of those routes is answered with a notice rather than a summary. The affected command is `/recap`, and the notice begins `/recap only runs when you ask for it yourself in this session`.